**Questions and answers: blocks and order in the math teacher plan**

These answers concern the teacher plan that the `k12-lesson-differentiation` skill (GitHub repository anthropics/k12-teacher-skills) outlines for math lessons.

*How does the outline become a document?* Every `##` heading in the outline turns into one of the document's `sections`, and the text beneath it supplies that section's blocks.

*Which block types are prescribed?* `from_shared` blocks carry the standard, the misconceptions and the exit ticket. `labeled` blocks carry the bold fields.

*What comes before the first section?* A header lists the verbatim standard, grade, duration, curriculum and learner needs. Curriculum is either IM, meaning Illustrative Mathematics, or General:

```markdown
# Differentiation Plan: [Lesson Title]

**Standard:** [verbatim]  **Grade:** [X]  **Duration:** [X min]  **Curriculum:** [IM / General]
```

*In what order do the sections run?* Learning Objective is first, then Differentiation Overview, Tier Design, Formative Check, Anchor Activity and Flexible Grouping. The plan ends with Why this works (1), Why this works (2) and Next Steps.

*Does the plan get its own version of the anchor activity?* It does not. The anchor activity is the task for early finishers, and the plan pulls it with `from_shared: anchor_activity`, so the teacher sees the same student-facing task that is printed on every worksheet. The plan adds only a single teacher-only line, explaining when to deploy the task and why it requires mathematical reasoning.

*Where do misconception notes appear?* They go in one note-style `callout` placed directly after the Tier Design table. Each tier that needs a note gets at most 2 sentences giving the error pattern and a teacher prompt, and the notes are never hidden within the table or a paragraph.